# Interview practice: explain the control plane and the data plane on Claude Platform

**Interviewer:** We build on the Claude API with the Anthropic CLI, `ant`, and an Anthropic SDK. How would you divide the work?

**Candidate:** By how static the resource is. Agents and environments change rarely, so I treat them as the control plane. I define, configure and debug them with `ant`. Their definitions sit in the repository under `agents/` and `environments/`, next to `claude-lock.json`, and `ant apply` syncs them.

**Interviewer:** Who runs that command?

**Candidate:** Either a person at a terminal or a CI job. Both are normal.

**Interviewer:** Is anything else control plane?

**Candidate:** Skills, vaults and files. The rhythm is the same: once per deploy, or ad hoc when someone needs to look. Typical calls are `list`, `retrieve` and `archive`, with `--debug` when investigating.

**Interviewer:** And the data plane?

**Candidate:** Sessions and events. The application creates a session for each task, streams its events, reacts to tool calls and sends events back. That happens every task or every turn, so it goes in application code through the SDK: `sessions.create()`, `events.stream()` and `events.send()`.

**Interviewer:** Suppose I want to inspect a session from my terminal. Does the split forbid it?

**Candidate:** No. The CLI and the SDKs reach an identical API, and `ant` has a subcommand for every resource, sessions included. The split is a convention about where a call lives. I would not run the product's per-turn loop out of a shell script, but that is a placement choice and not a missing capability.